**Redaction, request hooks, and secret references in the self-hosted Agent Proxy**

Redaction, request hooks, and secret references are the three ways to limit what Anthropic receives from a self-hosted Agent Proxy. The Agent Proxy, in public beta, is a component of Claude Code self-hosted environments. It runs on an organization's own Linux VM or Kubernetes pod, and the environment's runners point at it so that their sessions reach allowed hosts through it. Self-hosting the proxy doesn't mean that Anthropic receives nothing, because the proxy still sends some data to Anthropic.